**`You are not signed in to your organization's gateway` in Claude Code**

`You are not signed in to your organization's gateway` is a Claude Code message that appears where an LLM gateway uses company sign-in, available in Claude Code v2.1.347 or later. The **Sign in to your organization's gateway** screen calls for the same response: the developer signs in with their company account. On the screen, pressing Enter begins the sign-in. A developer who is already inside a session runs `/login` instead.